A security lead at a regional retailer already uses Microsoft's tools to control which apps can be used for work and under what conditions. Store managers carry company iPads, while many office staff use their own iPhones. Before approving an AI assistant for either group, she asks whether her existing controls can cover it.

Claude for Intune, the separate Claude app for iPhone and iPad that Anthropic announced on October 5, 2026, can be protected by an organization's IT team with Microsoft Entra Conditional Access and Intune app-protection policies. Those protections apply whether the device belongs to the company or to an employee, so the managers' company iPads and the office staff's personal iPhones both fall within reach of her team.